Claude Haiku 4.5 has a context window of 200K tokens, which corresponds to roughly 150k words. Its maximum output on the synchronous Messages API is 64K tokens. For input, the model takes both text and images, and what it produces in return is text only.